**Q: Can self-hosted Claude Managed Agents obtain OAuth tokens on its own, or do I always have to paste one in for an MCP server behind an authorization server?**

It can obtain them. The feature is called workload authorization grants (WAG), and it is in beta. Your self-hosted server creates a grant, which is a short-lived JSON Web Token (JWT) that it signs. It presents that grant to the OAuth authorization server guarding the MCP server and receives an access token in return. The token is fetched per agent and takes the place of one that you would otherwise supply yourself, so each agent can call the protected MCP server with a token obtained for it.